Avoiding a rollback of weeks of work is one reason Anthropic advises migrating a COBOL system component by component and validating after every step, since any failure is then fixed while it is still small. During this work AI handles the translation of COBOL logic into modern languages, wraps the legacy components that remain in APIs, and constructs scaffolding so that old and new code can run alongside each other. Anthropic's article on COBOL modernization calls the phase incremental implementation with continuous validation.